# Worked example: new connect tokens for two Docker Compose hosts

A team runs a Claude Enterprise MCP tunnel on two hosts with Docker Compose. Both used the same connect token, the credential a host uses to connect to the tunnel, and that token turned up where others could read it. An Owner has revoked it, so both hosts need a new one.

The Owner opens the tunnel's page in claude.ai and creates two tokens under **Connect tokens**, one per affected host, then passes them to the engineer through the team's secrets manager. On the first host, the engineer changes to the deployment directory and stores its token:

```bash
(
  sudo -v && printf 'Connect token: ' && read -rs TOKEN; echo
  [ -n "$TOKEN" ] && printf %s "$TOKEN" |
    sudo install -m 0400 -o 65532 -g 65532 /dev/stdin data/connect-token &&
    sudo ls -l data/connect-token
)
```

The listing for `data/connect-token` shows the current time and a size greater than zero, which is the expected result. Next the engineer recreates the tunnel client and reads its log:

```bash
docker compose up -d --force-recreate --no-deps tunnel-client
docker compose logs tunnel-client
```

The log has to contain `relay authenticated` and must have no `at capacity` line. The first host passes, and the engineer repeats the steps on the second host with the other token.

Earlier, while comparing **Certificates** with the engineer's list, the Owner noticed that the team's certificate authority (CA) had been revoked. Calls fail until it is replaced, but that job waited for the tokens. With both tokens deployed, the engineer now replaces the revoked CA.